**Corrupt, mistyped or unrenderable files in a Claude Messages API request**

A file in a Claude Messages API request may be corrupt, may be a different kind of file from the one its block takes, or may be impossible to render. Any of these problems in an image or document produces an HTTP 400 response, with the affected blocks listed in `paths` for the caller to replace or remove before retrying. During token counting, the list can be shorter than the full set of bad files, since counting halts at the first failing PDF and reports that block alone. The error code is `media_processing_failed`.